**Q:** We run a nightly Go job where Claude's code execution tool writes some charts and a CSV. The number of files varies. How should I structure things so all of them land on our disk?

**A:** Split it into a collect step and a download step. As you read the response, append every `output.FileID` from the code execution result blocks to a slice declared as `var fileIDs []string`. Then loop over the ids with the Anthropic Go SDK's `client.Files.Download`, create a local file named after the id, copy the body into it, and close both ends.

```go
for _, id := range fileIDs {
    file, err := client.Files.Download(ctx, id, anthropic.FileDownloadParams{})
    if err != nil {
        log.Fatal(err)
    }
    out, err := os.Create(id)
    if err != nil {
        log.Fatal(err)
    }
    if _, err := io.Copy(out, file.Body); err != nil {
        log.Fatal(err)
    }
    file.Body.Close()
    if err := out.Close(); err != nil {
        log.Fatal(err)
    }
}
```